Telling `api_key_scope_missing` apart from `claude_tag_writes_not_enabled` requires reading the response body, because both come with HTTP status 403 when a request for a Claude Tag Bundle's Plugins fails. On the Claude API's beta Get Bundle Plugins endpoint, the code sits inside the body's `error` object, under `details`, in `error_code`. Written as a full path, the field to read is `error.details.error_code`.